A technical writer is tidying a colleague's project for release in anthropics/claude-code-playground, a public Anthropic repository on GitHub. She has cleaned the source files, but a screenshot shows a browser address bar with an internal URL, and a prompt file refers to the project by its working codename. She asks whether images and prompts need cleaning too.

They do. The repository's pre-flight checklist, `_template/PREFLIGHT.md`, forbids internal codenames, go-links, internal hostnames or URLs, Slack links, and links to employee-only documents anywhere in an entry. It names the places this covers: code, comments, prompts, screenshots and transcripts.

Her cleanup therefore extends past the code. She retakes the screenshot without the internal URL, replaces the codename in the prompt, and searches the comments and transcript for Slack links and go-links before the pull request is opened.